**We have several Claude Enterprise orgs. Does one admin key work across all of them?**

*Our company has a few organizations that seem connected somehow. I'm unsure how far an Enterprise Admin API key extends.*

That depends on the scopes it holds. A Claude Enterprise organization normally sits under a parent organization, and one parent can contain several linked organizations.

The majority of scopes stay local: they act on the organization where the key was created and nowhere else. Three kinds can extend beyond it:

* Compliance API scopes, such as `read:compliance_activities`
* group scopes, `read:rbac_groups` and `write:rbac_groups`
* the audit scope, `read:org_audit`

Each kind has its own conditions. For example, a new key's Compliance API scopes cover all linked organizations only when the key is created at admin.claude.com.